Protecting the time and space for judgment, not replacing it, is where Jackie Vullinghs locates AI's value in venture investing. The Airtree Partner believes that great investing rests on judgment, conviction and relationships with founders, and that these will always be human. Asked by Anthropic where the impact on the investment workflow was greatest, Vullinghs pointed to narrowly and explicitly scoped tasks done routinely, like preparing for meetings, as the work most changed by Claude Cowork.